**One of our classic claude.ai projects shows as archived, and nobody remembers archiving it. Did it get upgraded, and will the ID in my tagging script still work?**

An upgrade is a possible explanation. Upgrading archives the classic project and creates a second project, called the upgraded project, in the new projects experience. That second project has a separate ID.

Your stored ID remains usable: the beta project tag endpoints accept both the classic ID and the upgraded project's ID. They point to different projects, however. New work runs in the upgraded project, so use its ID when that work is what you want to tag.